An organization that runs other Claude Code features through Microsoft Foundry, Amazon Bedrock, or Google Cloud's Agent Platform might look for pull request review charges from that provider. They are found on the Anthropic bill instead. Whichever of these platforms the organization uses elsewhere, Anthropic's bill is where the costs of Claude Code Review appear.